A day's Claude Code usage records may not fit in one response, since a page holds 20 records by default and at most 1000 (set with `limit`). The Claude API's beta endpoint `GET /v1/organizations/usage_report/claude_code` signals leftover records with `"has_more": true`. To continue, repeat the request with the `page` query parameter set to the opaque cursor token from the previous response, which is found in `next_page`.

```json
"has_more": true,
"next_page": "page_MjAyNS0wNS0xNFQwMDowMDowMFo="
```